A food-truck finder app keeps self-hosted Claude Managed Agents on Docker Compose. Before finishing a restore, its developer wants the menu files from a session created after the backup, and he has been guessing which Docker volume holds them.

Session volumes carry the label `cma-server.workspace=true`, and each is named `<project>-ws-<session-id>`:

```bash
docker volume ls --filter label=cma-server.workspace=true
```

Both values come from the volume's name. The export first confirms that the volume exists with `docker volume inspect`, then mounts it read-only and writes a tar file:

```bash
project=<project>
session=<session-id>
docker volume inspect "$project-ws-$session" >/dev/null &&
docker run --rm --pull never --user 0 --entrypoint tar \
  --mount "type=volume,source=$project-ws-$session,target=/workspace,readonly" \
  "$project-sandbox" -C /workspace -cf - . > "workspace-$session.tar"
```

Afterward, `tar -tf` on the archive should list the expected menu files, which are untrusted because an agent wrote them.